**Q: Sections in a competitive-brief output?**

Seven. The competitive-brief skill, from the product-management plugin in Anthropic's anthropics/knowledge-work-plugins repository, structures the generated brief in this order:

1. Competitor Overview
2. Feature Comparison
3. Positioning Analysis
4. Strengths and Weaknesses
5. Opportunities
6. Threats
7. Strategic Implications

The first four describe and compare the competitors themselves. Opportunities and Threats turn to what those findings mean for your position, and Strategic Implications connects the analysis to product strategy. Claude writes these in the third step of the skill's workflow, after scoping the analysis with the user and researching the competitors.